Three instructions sent back to back to a Claude Managed Agents session are normally handled in the order sent, whether the session is `running` or `idle`; this is message queuing, and no reply is needed between them. Only settle events get through in two cases. If the session has paused at its spending budget, the budget must be changed or removed to resume, a state named `budget_reached`. If it is waiting on the client, a `user.message` is a 400 unless the session has async tools, a state shown as `stop_reason: requires_action`.